Within about a minute of an admin blocking `uploads.example.com` in a Claude Tag Bundle, the new rule reaches Slack threads, both existing and new ones. A thread in which Claude has already started a task gets the change too. That timing is how the Claude Tag API (beta, Claude Enterprise organizations only) treats changes to domain entries, the allow and block rules that control which hosts Claude's network requests can reach.